A developer at a legal-drafting startup writes a thin HTTP wrapper with two jobs: managing the firm's packaged drafting guidance, and creating the agents that use it. She is unsure whether every request needs the same opt-in header.

The packaged guidance is a set of custom skills, which are reusable, filesystem-based resources that give Claude Managed Agents domain expertise. Two separate surfaces are involved, and their header needs differ.

| Operation | Beta header |
|---|---|
| Creating an agent in Managed Agents | `managed-agents-2026-04-01` |
| Managing custom skill definitions with the Skills API | None needed |

The Skills API is out of beta, so her wrapper can send those calls without a beta header. Attaching a skill is another matter. The `skills` array is part of the agent definition, so a request that creates an agent with a custom `skill_id` is agent creation and uses `managed-agents-2026-04-01`.